Priya administers a small company's staging servers. She lets Claude Code run shell commands in the infrastructure repository, and her current safeguard is reading the transcript afterward to see whether anything destructive happened. By then the command has already run.

She needs code that steps in before the action, and in Claude Code that is a PreToolUse hook. A hook is deterministic code that runs at a fixed point in the agentic loop, and PreToolUse fires before a tool call. That timing makes it the enforcement primitive, since it can block a call before it runs.

Priya registers a PreToolUse hook in a settings file and sets its `matcher` to `Bash`, so it watches shell commands. When her script sees a forbidden command, it prints JSON with `permissionDecision` set to `deny` and exits zero. A simpler script can exit with code 2 instead. Exit code 1 would not block the call.